# Worked example: matching three questions to Zoom plugin skills

A developer is building a native Android app on the Zoom Contact Center SDK for Android and works with the partner-built Zoom plugin for Claude, from the anthropics/knowledge-work-plugins repository. Three questions come up, and each belongs to a different skill in the plugin.

**Question 1: when should the SDK start, and when should services be released?** This falls to the `contact-center/android` skill. That skill carries the setting `user-invocable: false` and declares a list of trigger phrases: "contact center android", "zcc android", "zoomccinterface android", "zoomccchatservice", "zoomccvideoservice", "releasezoomccservice" and "android rejoin". The phrase "releasezoomccservice" matches the release half of the question. The skill's hard guardrails answer both halves. The SDK is initialized in `Application.onCreate`, and services are released on teardown.

**Question 2: where does Contact Center app and engagement context come in?** The Android skill lists this topic under its common chains, which are pointers to other skills in the same plugin. The destination is the `zoom-apps-sdk` skill, linked as `../../zoom-apps-sdk/SKILL.md`.

**Question 3: how can Contact Center work be automated through an API?** A second chain covers this case. Contact Center API automation goes to the `rest-api` skill, linked as `../../rest-api/SKILL.md`.

| Topic | Skill |
|---|---|
| Android initialization and service release | `contact-center/android` |
| Contact Center app and engagement context | `zoom-apps-sdk` |
| Contact Center API automation | `rest-api` |